**Describing a Wolfram Alpha tool to Claude**

*I've written my Python function for Wolfram Alpha. What do I pass to the Claude API so that Claude knows which arguments it takes?*

Pass a `tools` list in which each entry has a name, a description and an input schema. The Claude Cookbook recipe from April 3, 2024 defines one entry:

```python
tools = [
    {
        "name": "wolfram_alpha",
        "description": "A tool that allows querying the Wolfram Alpha knowledge base. Useful for mathematical calculations, scientific data, and general knowledge questions.",
        "input_schema": {
            "type": "object",
            "properties": {
                "search_query": {
                    "type": "string",
                    "description": "The query to send to the Wolfram Alpha API.",
                }
            },
            "required": ["search_query"],
        },
    }
]
```

The `input_schema` lists the arguments Claude can supply. Here there is a single one, the string `search_query`, and it is required. Note the property name: it is `search_query`, not `query`.